**Q: I gave a wrong answer during the legal-builder-hub setup. I assume the config is just a file I can open and fix myself?**

You assume correctly. The configuration of the legal-builder-hub plugin, from Anthropic's anthropics/claude-for-legal repository, is a plain text file that you can read and edit directly:

```
~/.claude/plugins/config/claude-for-legal/legal-builder-hub/CLAUDE.md
```

The plugin's cold-start-interview skill, which runs the setup interview, has Claude close by saying that "Anything you answered can be changed", and it lists editing the file directly as the route for a quick change. For a larger revision, the same note offers `/legal-builder-hub:cold-start-interview --redo`, which runs a full re-interview.